**Is there a way to use Benchling's AI from inside Claude instead of switching apps?**

Yes. Benchling offers a connector for Claude, listed in the Claude marketplace at claude.com/marketplace/plugins/benchling. The listing sums it up in one line: "Access Benchling's scientific AI for research in Claude." Benchling is an R&D platform, and the connector brings its scientific AI directly into Claude, so research questions can be asked there. The marketplace page carries an "Add to Claude" button, which opens in a new tab. One condition applies before the connector can be used: AI Chat must be enabled in your Benchling account.